Anyone wanting to watch keynotes, demos and conversations with the teams behind Claude after the fact can replay recordings of them. The event page on claude.com describes this material as "ready to replay". It was captured at Code w/ Claude 2026 Tokyo, an event whose sessions ran primarily in English with some in Japanese.